Priya runs customer support for an online furniture retailer. Her customers reach out from a website and from a phone app, and her agents work inside the Zoom client all day. She asks her developer whether one piece of guidance covers all of those places.

The Zoom plugin, a partner-built Claude plugin in the GitHub repository anthropics/knowledge-work-plugins, includes a use case named Contact Center Integration. Its subject is building support and engagement workflows with Zoom Contact Center across app, web, and mobile surfaces, which matches Priya's three entry points. Her developer can open it at `partner-built/zoom-plugin/skills/general/use-cases/contact-center-integration.md`. From there it points onward to the `contact-center` skill's `SKILL.md` and `RUNBOOK.md` files.